A skill from one Model Context Protocol (MCP) server could steer the model into reading resources from a different connected server, using the host as a confused deputy. To block this, a model-callable read tool like `read_resource` only issues `resources/read` against the skill's own server. Reaching another server takes the user's explicit approval for each individual call, and the prompt names both servers. The host tells servers apart by labels it assigns itself and does not rely on `serverInfo.name`, which a server reports about itself. SEP-2640, the Final MCP Skills Extension created 2026-04-23, calls this mandatory rule origin-scoped resource reads.